**What a Claude thinking block contains, and what you pay for it**

Thinking is the work Claude does before it answers a request. A response from the Claude API can carry that work in a thinking block, but the text in the block is not a transcript. A separate model reads Claude's full thinking and writes a summary that preserves the key ideas, and that summary is what a developer receives.

The `display` setting governs how much of the reasoning is shown, yet none of its values exposes the raw thinking. A team with the rare need for the unsummarized text should write to Anthropic sales at sales@anthropic.com.

Billing follows the full thinking, not the visible text. Whichever `display` value a request uses, `"omitted"` included, the charge covers everything Claude thought. Hiding the summary is therefore not a way to reduce cost.

What `"omitted"` can change is timing in a streamed response. With that value, the API sends no thinking text ahead of the answer, so the first words of the answer can reach the user earlier.

Consider two streamed requests that involve the same amount of thinking, one that shows a summary and one that sets `display` to `"omitted"`. The thinking charge is the same for both. The first request gives the user a summary to read before the answer. The second gives no thinking text, and its answer can begin sooner. Neither request returns the raw thinking.